A customer may want Claude's most capable models inside your product, yet their security team first asks where safety data ends up and whose staff looks at it. Claude Platform lets a company that serves Claude to customers answer that the data sits in a bucket held by the company or by the customer. Eligible customers can then use the supported models on that basis. The feature behind this arrangement is Enterprise Frontier Safeguards (EFS), and offering it to your customers is in beta.